**Q: I've been reading through the claude-for-manufacturing plugin and I keep wondering why the quality skills bother writing to a database at all. They already produce the nonconformance report, so why leave a row behind too?**

The reason is how little one run can see. A single run knows only the one nonconformance report (NCR) in front of it, while a register of open corrective actions needs every other NCR as well. To close that gap, each NCR run and each 8D run (the eight-discipline investigation drafted by `root-cause-capa`) leaves a row in the register's own database. That row is the quality register record. The Quality Register dashboard page is then rebuilt from all of the rows together.